Shreya Garcia handles finance for a company that has just sold one of its divisions. The division keeps its Slack workspace, and people there still @-mention Claude daily, with that usage charged to her Claude organization. She asks the admin how quickly both can end.

Disconnecting the workspace from Claude Tag, Claude's Slack integration, settles both. The admin clicks **Disconnect** on the workspace's row under **Connected workspaces** at **Claude's access > Channels > Slack** and confirms by typing its name. Claude stops responding in that workspace's channels right away, and the organization is no longer billed for Claude usage there.

Before confirming, they should know that a disconnect also permanently deletes the workspace's Claude data, including sessions, memory and channel routines.